**Q: Is "be maximally thorough" a harmless thing to put in a Claude API system prompt? I always figured it could only help.**

It has a measurable price. On representative benchmark evals, that instruction raised per-case cost by 39%, and the cause was tool calls that the task did not need. It belongs to a family called action-triggering instructions: short phrases that make an agent do additional work. Their cost shows up in what the agent does afterwards, so a look at the prompt's token count will miss it. If your agent has tools and carries this phrase, look through transcripts for unneeded calls, then measure the prompt without it on your own eval, since your number may differ from 39%.